**Telling two kinds of Claude Code exit apart in Python**

An application on the Python Claude Agent SDK (`claude-agent-sdk` 0.2.140 or later) may want one path for exits where the Claude Code CLI reported an error result and another for exits where it didn't. Clause order decides whether that works. The narrower clause has to come before `except ProcessError`, which would otherwise catch both kinds.

```python
try:
    await run_agent()  # your own function
except ResultError:
    ...  # error result reported
except ProcessError:
    ...  # no error result
```

The reason is inheritance: `ResultError` subclasses `ProcessError`.